**Q: In the CopilotKit finance assistant quickstart the page loads fine, but the chat throws errors. I figure the logs to read are the ones from the server on :8787 and not Vite's. Sound right?**

That's the right place to look. In the copilot-kit-ag-ui quickstart from anthropics/claude-quickstarts, `npm run dev` starts two processes: the web app on :5173 and the Express server on :8787, which hosts the CopilotKit runtime (`CopilotSseRuntime`) and the `ManagedAgentsAgent` that talks to the Claude Managed Agent.

The Vite dev proxy forwards `/api/copilotkit` to the server on :8787, so those requests are handled there. When the browser shows chat errors while the web server is healthy, diagnose the problem from the server logs on :8787.